Memory and dreaming are two features of Claude Managed Agents that, in Anthropic's description, together form a memory system for self-improving agents. Memory lets each agent capture what it learns as it works. Dreaming, a scheduled review of sessions and memory stores, refines that memory between sessions: it pulls shared learnings across agents and keeps the memory up to date.